An organization can designate one artifact as the default for an artifact type, such as its default design system, and can later clear that choice. Doing either leaves the artifacts involved unmodified. The Claude Compliance API reports the setting or clearing of this default through `GET /v1/compliance/activities`, where the activity type to look for is `claude_artifact_type_default_updated`.